**Q: A colleague insists the Compliance API can't hand back Claude Docs documents in an Office format. Still true?**

That changed on October 8, 2026, when the Compliance API gained the ability to download Claude Docs documents as Word files, in beta.

A second beta addition landed the same day. The Compliance API's chat endpoints began to also return chats from the unified Claude experience. That addition was for Claude Enterprise organizations, and it worked with an existing Compliance Access Key, so no new key was needed for it.